Sessions in a parcel-locker help agent last only a few turns. Its developer heard of a sevenfold difference from discounting repeated input, turned on prompt caching, and suspects a bug because the gain is far smaller.

A modest gain is expected here. Prompt caching discounts input that gets re-read, and shorter loops re-read less. Anthropic priced recorded runs, each model at its default effort, and found that going without caching cost:

- 1.7 times as much for Claude Haiku 5.5 on a Claude Managed Agents task set with short sessions
- 3.1 times as much for Claude Sonnet 5.5 on SWE-bench Pro
- 3.3 times as much for Claude Opus 5.5 on SWE-bench Pro
- 7.3 times as much for a small Claude Sonnet 5.5 agent that triages bug reports

These internal figures are directional. The locker agent resembles the short-session case, and its own measurements give the real number.